Two colleagues read about copying tool arguments into HTTP headers. One maintains an MCP server with forty existing tools and dreads editing them all. The other maintains the client and hopes to skip the feature.

SEP-2243 (an MCP proposal for the Streamable HTTP transport, created 2026-02-04, now Final) gives them different answers. The feature is `x-mcp-header`, an extension placed in the JSON Schema of a tool property to have that parameter mirrored into a header on `tools/call` requests. It is optional for servers, and existing tools without the property continue to work unchanged, so the forty tools need no edits.

The client maintainer has no such choice. Clients implementing the MCP version that includes this specification MUST support `x-mcp-header`. Both should check the current MCP specification, because the SEP does not reflect later protocol changes.